Claude Code has no dedicated usage screen on Claude Platform on AWS, the Anthropic-operated Claude offering billed through AWS Marketplace. Its usage is shown together with other usage in the general usage view. Two related capabilities are also not currently available on this platform: the Claude Code Analytics API, and the Claude Code workspace, which comes with automatic rate limits.